What setting gets the most speed out of a support chatbot once a developer has moved it to Claude Haiku 5.5? The answer lies in effort, the level that is lowered when quicker replies are wanted. For conversational back-and-forth with customers and for tool tasks that are short, the fitting choice is also the one at which Claude Haiku 5.5 is fastest: the effort level `low`.